Claude Fable 5.2 reads a coding prompt for who the code belongs to and adjusts its edits to match. Anthropic tried three framings on small coding tasks. When told that the code base was its own, the model often consolidated duplicated code and sometimes fixed related problems that nobody had raised. With the code base presented as someone else's, or with nothing said about ownership, it tended to add to the structure already in place, even when doing so repeated existing code.